**Self-test: Claude API releases, October 2024 to February 2025**

Cover the answers and try each question first.

**1. A response came back from the Claude API. How can you tell which organization the request's API key belongs to?**
Read the `anthropic-organization-id` response header. It was added to all API responses on February 10, 2025.

**2. Which setting holds Claude to one tool or none, and where does it go?**
`disable_parallel_tool_use: true`, set within the `tool_choice` field. The option was introduced on October 3, 2024, and ensures that Claude uses at most one tool.

**3. Name the two official SDKs released on December 17, 2024, and their stage.**
Java and Go, each in alpha. Java moved up to beta on January 31, 2025.

**4. Which model were the computer use tools of October 22, 2024, meant for?**
The upgraded Claude Sonnet 3.5, which became available on the Claude API that day. The tools were defined by Anthropic.

**5. What limitation did Claude Haiku 3.5 have when it joined the API on November 4, 2024?**
It was a text-only model.

**6. Were Claude 2 and Claude 2.1 retired on November 6, 2024?**
No. That date retired the Claude 1 and Claude Instant models. The deprecation of Claude 2, Claude 2.1 and Claude Sonnet 3 was announced later, on January 21, 2025.

**7. What replaced the Messages API's tokens per minute rate limit on November 20, 2024?**
A pair of limits, one for input tokens per minute and one for output tokens per minute.